**Is there any way to get zero retention on Claude Fable 5.2?**

Yes, if your organization is eligible. The route is Enterprise Frontier Safeguards (EFS), which is Zero Data Retention (ZDR) for organizations using Claude's most capable models, Claude Fable 5.2 among them. Under EFS, Anthropic doesn't retain your prompts and responses. What does get written is Sealed Safety Data (prompts, responses, and model reasoning, encrypted in Anthropic's format), and it goes to storage that your organization owns.

Keep in mind that EFS is in beta. It's offered under your agreement with Anthropic, such as the Internal use only terms, the Commercial Terms of Service, and the Service Specific Terms.